**Putting a real product in an avatar's hands with QuickDesign**

To produce a 9:16, 2K still of an avatar holding a specific sneaker, the QuickDesign skill combines three photos in one edit. Identity comes from the avatar shot, which is passed first and becomes `@Image1`. A side view of the product follows as the hero reference `@Image2`, and a top view adds detail as `@Image3`. The output is written to `./edit.png`, and the model that performs the edit is nano-banana-2.

```bash
quickdesign image generate \
  --model nano-banana-2 \
  --reference-image /path/to/avatar.jpg \
  --reference-image /path/to/product-side.jpg \
  --reference-image /path/to/product-top.jpg \
  --aspect-ratio 9:16 --resolution 2K \
  --prompt "@Image1 holds a sneaker matching @Image2 exactly (replicate the stitching pattern visible in @Image3)..." \
  -o ./edit.png --wait
```